**Q: Do I have to build a separate "errors only" tool?**

My understanding is that anything a tool returns lands in front of the model, so trimming has to happen on my server. Correct?

**A:** Not with programmatic tool calling on the Claude API. There, Claude calls your tool from Python in the code execution container, and the script can filter the result before it reaches the context window. On a supported model such as `claude-opus-5-6`, the code might be:

```python
log_text = await fetch_logs({"server_id": "srv-01"})
errors = [line for line in log_text.splitlines() if "ERROR" in line]
print(f"Found {len(errors)} errors")
for error in errors[-10:]:
    print(error)
```

The script drops every line without "ERROR" and prints a count plus the final 10 matches rather than the full log. It requires code execution tool version `code_execution_20260120` or later.